**I noticed self-hosted Claude Managed Agents gets an exception on zero data retention. Presumably HIPAA has a similar carve-out?**

It has none. Managed Agents is not eligible for HIPAA, and that status applies to all of its sub-features. Vaults, which hold an end user's credentials for third-party services, are among those sub-features and are not eligible either. The exception you saw, self-hosted Managed Agents under Legacy ZDR, belongs only to the zero data retention (ZDR) status. The endpoints covered by these data handling terms are `/v1/agents`, `/v1/sessions` and `/v1/environments`. Managed Agents is a beta, accessed with the `managed-agents-2026-04-01` header.